**Not on the list of keys**

The developer of a real-estate listing assistant has finished moving her nightly cost-reporting job to a new secret. She opens the **API keys** page in the Claude Console to remove the previous one and sees only the keys her app uses to send messages.

That page lists Developer API keys, which work with the APIs that call Claude, such as Messages and Files. Her reporting job used a Console Admin API key: a stored secret that belongs to a Claude Console organization and manages and reports on it. This kind of key is deleted on a separate page, **Admin keys**, in the Claude Console:

https://platform.claude.com/keys/admin-keys

Deleting is the last step of a replacement, so she first confirms that the job's calls succeed with the new key. An Enterprise Admin API key, by contrast, is deleted in claude.ai.